Every test is green, yet Farah, a frontend developer, still doesn't know whether her new settings page works when someone opens it. After each change from Claude Code she starts the app by hand and clicks through it herself.

The `/run` skill bundled with Claude Code is meant for this gap. It launches and drives the project's app so that a change is seen working, not only passing tests.

Farah's app has an unusual startup sequence, so a second bundled skill helps. `/run-skill-generator` writes a per-project skill that teaches `/run` and `/verify` how to build, launch, and drive the app from a clean environment.

```
/run-skill-generator
/run
```

The generator records the project's own build and launch steps as a skill, and `/run` is what she types to see the settings page change in action.